# Worked example: a study plan for a product manual assistant

A developer wants to build an assistant with the Claude API that answers questions about a large set of product manuals and can look up stock levels. She maps each requirement to lessons in "Building with the Claude API", a course on Claude Academy.

**Getting a chat running.** She has never called the API, so she begins with the Accessing Claude with the API module. Accessing the API, getting an API key and making a request come first. For the chat itself she studies multi-turn conversations, system prompts and response streaming, and she finishes the module with temperature and structured data.

**Looking up stock.** This requirement sends her to Tool use with Claude. She takes the lessons on tool functions, tool schemas, handling message blocks and sending tool results, followed by multi-turn conversations with tools and using multiple tools. Fine grained tool calling, the text edit tool and the web search tool are in the same module.

**Searching the manuals.** Retrieval Augmented Generation (RAG) is taught in RAG and Agentic Search. Her list there is text chunking strategies, text embeddings, the full RAG flow, implementing that flow, BM25 lexical search and the multi-index RAG pipeline.

**Handling the files.** The manuals are PDFs with pictures, so she adds PDF support, image support and citations from Features of Claude. She also marks that module's lessons on prompt caching and its rules, and leaves extended thinking and code execution with the Files API for a second pass.